Before a company-wide rollout, Beatriz tested a default claude.ai Project for usage reports on her own Windows laptop. She added the policy to the repository's `.claude/settings.json`, then tried her user registry, and nothing changed either time. The locations were the cause.

The Claude Code setting `attributionProjectPolicy` (v2.1.305 or later) has managed scope, which means it works only in the settings an organization deploys. Claude Code ignores the key in user settings (`~/.claude/settings.json`), project settings (`.claude/settings.json`), local settings (`.claude/settings.local.json`) and anything passed with `--settings`. On Windows it also ignores the key in the user-writable HKCU registry.

Beatriz needs to deploy it in `managed-settings.json`:

```json
{
  "attributionProjectPolicy": {
    "default": "0189c4f2-7d3a-7b1e-9c5d-2f6a8b0e1d34"
  }
}
```

For a value in a personal or repository file, the key to use is `attributionProject`, which can go in any settings file.